The inbox-manager skill in Anthropic's Small Business plugin also works when there is no connector. In that case it produces the same email digest with a different last line, and the drafts are the deliverable. Its example, for 11 drafts, reads:

```
Here are the 11 drafts, ready to copy into your mail client. Want them as
one file or one at a time?
```

The skill describes this as "a complete outcome, not a degraded one," since the owner still skipped the hour of triage and the hour of writing.